**Undoing a Claude for M365 store swap: what it removes**

Undoing the swap reverses an IT procedure on Windows that put an earlier Claude for M365 store (chat history and uploaded skills) back after a Microsoft 365 update. The undo takes the earlier chats and skills out of the add-in again. It also takes out whatever the user created or changed while the earlier store was in place, and that work can't always be put back. Before starting, have the user download the transcripts they need and save each skill to claude.ai, where the skill stays.